**We want to rerun a task against an earlier revision of our agent to compare results. Does Claude Managed Agents let a session do that?**

Yes, through the shape of the `agent` field on CreateSession (beta, header `managed-agents-2026-04-01`). A string ID is shorthand for the agent's latest version. An object with `type`, `id` and `version` names a specific version.

For the current revision:

```json
{ "agent": "agent_abc123", "environment_id": "env_abc123" }
```

For an earlier one:

```json
{
  "agent": { "type": "agent", "id": "agent_abc123", "version": 2 },
  "environment_id": "env_abc123"
}
```

Create one session each way and send both the same task. To see which versions exist, call `client.beta.agents.versions.list` in the Python or TypeScript SDK.